Lena is a second-year biology major. Her roommates use AI for everything from lab summaries to internship applications, and she feels she is either missing out or about to use it badly. She wants to learn to work with AI in a way she can stand behind, both for her classes and for figuring out what comes after graduation.

Claude Academy offers a course aimed at her situation: AI Fluency for students. It helps students develop AI fluency skills for three purposes, namely learning, career planning, and academic success, and it does so through responsible AI collaboration. That covers her coursework as well as her internship questions. Lena can reach the course through the Claude for higher education collection at https://academy.claude.com/collections/higher-education, where it appears among the "Start here" courses.